A chemistry teacher who codes on weekends wants an AI assistant to draw on a fixed set of reference tables. The tables never change, and he dreads writing change-notification code just to publish them through a Model Context Protocol (MCP) server.

He can skip it. The tables are MCP resources, data a server shares as model context, and the 2026-07-28 specification makes both notification features of the `resources` capability optional. A server may advertise `listChanged` (notifications when the resource list changes) and `subscribe` (update notifications for specific resources) each on its own, both at once, or not at all.

Since his server supports neither, he may omit both fields:

```json
{
  "capabilities": {
    "resources": {}
  }
}
```

The `resources` capability itself must still be declared. If he later supports only one feature, he can advertise just that one.